# Troubleshooting: thinking cost is unclear in a Claude API agent

These entries apply to agents that call the Claude API from Python with adaptive thinking and run a tool loop.

**"The thinking looks short, so I assumed it was cheap."** With `"display": "summarized"`, the thinking blocks hold summary text, which doesn't reveal the cost. Take the figures from `response.usage`.

**"I can't find the thinking count."** It is nested under the output details. Check that those details exist before reading from them:

```python
if details := response.usage.output_tokens_details:
    print(details.thinking_tokens, "of", response.usage.output_tokens)
```

**"My total comes out too high."** The code may be adding `thinking_tokens` to `output_tokens`. The first is a share of the second. A sample turn on Claude Opus 5.5 reported 733 output tokens, and the 148 thinking tokens were among those 733.

**"I budgeted for thinking as output only."** Thinking counts as output on the request that produces it, and it then returns as input on later requests, when the history is sent again.

**"My per-question figure comes out too low."** The code may be reading only the last response. Answering one question can take a request for each round of tool calls plus one for the answer, so keep running sums of both counts over all of them.

**"I want Claude to think more, or less."** Change the effort setting, run the same questions again, and set the new output and thinking counts beside the old ones.